**Order notices removed, and still no customers**

A candle maker who sells online blocks her storefront's automatic emails from a daily count, yet the total still looks far too high for the number of customers who actually wrote. The Gmail inbox traps guide in Anthropic's Small Business plugin says that excluding the obvious storefront sender is not enough, because machine mail arrives in two layers.

Layer one is storefront and processor mail: order placed, payment received, payout sent, refund issued. Layer two is what remains after that filter and is still noise: SaaS onboarding drips, product newsletters, ad-credit promotions, sign-in notifications and one-time password mail. The candle maker removed only part of the first layer. The guide tells mail-reading skills to filter both layers before counting anything as inbound human mail.